Years of custom annotations and tight validation rules have piled up in the JSON definition a bike-share company uses for damage reports. The developer pastes it unchanged into a `claude-opus-5-6` request and gets a 400 back.

Structured outputs on the Claude API, which makes Claude's reply follow a schema sent in `output_config`, doesn't accept everything a schema can contain. A 400 error on the schema calls for two removals: the unsupported features, and any nonstandard keyword that the error names. Reading the error text is therefore the first move, since it can identify the keyword to delete.

Editing by hand isn't the only route. Most SDK helpers can transform a schema that uses unsupported constraints, so the developer should check whether the helper in their SDK is among them.